An application developer named Tomasz opens his tracing backend to debug a bad reply and wonders whether he should expect to find the conversation text inside the spans at all. That depends on how the Anthropic telemetry destination, the OTLP/HTTP endpoint his organization registered, is configured. In the Anthropic Terraform provider, the `anthropic_beta_telemetry_destination` data source exposes this as `traces.content_mode`, a read-only String that states what the exported spans contain. It has two available values, `"metadata_only"` and `"content"`. Tomasz can print the setting before he spends more time searching through spans:

```hcl
data "anthropic_beta_telemetry_destination" "tracing" {
  destination_id = "tdst_..."
}

output "span_contents" {
  value = data.anthropic_beta_telemetry_destination.tracing.traces.content_mode
}
```

The output is either `metadata_only` or `content`. The provider is beta software, so later versions may bring breaking changes.